Fatima built a weather server with several tools, and she emails every client developer a paragraph explaining which tool suits which question, hoping they will paste it into their prompts.

Model Context Protocol (MCP) version 2026-07-28 has a place for that paragraph. The optional `instructions` field of `DiscoverResult`, the result of a `server/discover` request, holds natural-language guidance describing the server and its features. Clients can use it to improve an LLM's understanding of the available tools, for example by including it in a system prompt:

```json
"instructions": "This server provides weather and resource utilities. Prefer `get_weather` for forecast lookups."
```

Fatima should focus the text on information that helps the model use the server effectively. It should not duplicate what the individual tool descriptions already say, so she removes any sentences copied from them.